Four origins are possible for a Skill read through the beta Terraform provider `anthropics/anthropic`. A Skill resolved from an installed plugin reports `"plugin"`, and a sample Skill that Anthropic published reports `"anthropic_example"`. One that Anthropic published as shared and read-only reports `"anthropic"`, while a Skill that the platform user wrote, private to their workspace, reports `"custom"`. The value is the String `type`, nested inside the read-only `source` attribute of the `anthropic_skill` data source.

```hcl
output "origin" {
  value = data.anthropic_skill.example.source.type
}
```